A firmware team that makes smart thermostats avoids SDKs in its build scripts and uses plain cURL. An engineer exported the address of the team's own agent server, copied an example request for creating an agent, and noticed that the URL in it still names Anthropic's host.

The server is a self-hosted Claude Managed Agents server. The official SDK and the `ant` CLI read its address from `ANTHROPIC_BASE_URL`, but a raw HTTP request goes to whatever URL is written in it. The cURL examples for the hosted Managed Agents service name `https://api.anthropic.com`.

So before running the request, the engineer replaces `https://api.anthropic.com` in the URL with `$ANTHROPIC_BASE_URL`. The API is the same on both, and the key to send is the server API key instead of a Claude API key.